**Reading or updating one self-hosted work item from Go**

A single item of self-hosted work in an environment is addressed at the Claude API path /v1/environments/{environment_id}/work/{work_id}, where GET reads it and POST updates it. The Anthropic Go SDK represents the result of either request as `*anthropic.BetaSelfHostedWork`, and it asks for the work ID as the string argument. Reading goes through the beta method `client.Beta.Environments.Work.Get`, and updating goes through `client.Beta.Environments.Work.Update`.

```go
// getParams is an anthropic.BetaEnvironmentWorkGetParams
work, err := client.Beta.Environments.Work.Get(ctx, workID, getParams)

// updateParams is an anthropic.BetaEnvironmentWorkUpdateParams
work, err = client.Beta.Environments.Work.Update(ctx, workID, updateParams)
```